**Why local Claude Code sessions are missing from the monthly recap**

For three weeks, a game developer ran Claude Code sessions locally on his desktop machine almost every day. When he opens Claude's summary of his month on his iPhone, it looks much quieter than the month felt, and he wonders whether something broke.

The summary is the monthly recap, which shows how a user works with Claude each month, and the gap matches a stated limit. According to Anthropic's Claude changelog, work that runs only on the user's own computer isn't included in the recap. Local Claude Code sessions are the example Anthropic gives.

His local sessions fall in that category, so the recap leaves them out. He should read it as a partial picture of his month with Claude, one that omits whatever ran only on his own machine.